**Can I reduce sandbox approval prompts for all our Claude Desktop users from managed settings?**

*I administer Claude Desktop for our engineers. They're tired of approving sandboxed shell commands in Code sessions. Can I push a fix centrally?*

Yes. You can set `sandbox.autoAllowBashIfSandboxed` to `true` in Claude Code managed settings. The key is off by default, and with it on, most sandboxed commands run without asking, though not every one.

Check one thing before you deploy it. Claude Code managed settings can replace the sandbox, along with other policy values, that Claude Desktop supplies. That sandbox is what your Claude Desktop configuration produces: network limits from `allowedEgressHosts` and filesystem limits from `allowedWorkspaceFolders`. Read up on how Claude Code's managed settings interact with Claude Desktop's policy first, so that a change meant to cut prompts doesn't unexpectedly replace those limits.